**How automatic prompt caching places its breakpoint on the Claude API**

Prompt caching on the Claude API stores a prefix of the rendered prompt so that later requests can read it back instead of processing it at full price. The point where a cached prefix ends is called a breakpoint. A developer can mark breakpoints by hand on individual content blocks, or can let the API choose one through automatic caching.

Automatic caching is switched on with a `cache_control` field at the top level of the request, beside fields such as `system` and `messages`, and not inside any content block:

```json
"cache_control": {"type": "ephemeral"}
```

The system then puts the breakpoint on the last cacheable block. As turns are appended, the breakpoint moves forward with the conversation. When the final block is not an eligible cache target, the system walks backward to the nearest block that is eligible, and it does so silently. If it finds no eligible block, it skips caching for that request.

An entry created this way has a time to live (TTL) of 5 minutes by default. The top-level field also accepts a 1-hour lifetime:

```json
"cache_control": {"type": "ephemeral", "ttl": "1h"}
```

This behavior matches the standard hand-placed pattern for chat, in which the marker sits on the last content block of the newest turn so that each request reuses the whole earlier conversation. Automatic caching delivers that pattern without code that adds or relocates markers, which makes it the right default for multi-turn conversations. It is not offered on every model or platform, however. Where it is missing, the top-level field is rejected and only block-level markers work.